Entry multiple, leverage, exit multiple and growth scenarios are the four variables that Claude is told to vary when it models private equity returns through one slash command in Anthropic's GitHub repository anthropics/financial-services. Before the modeling, the command has Claude load a skill called `returns-analysis`. That command is `/returns`, which ships in the repository's private-equity vertical plugin under the description "Build IRR/MOIC sensitivity tables" (IRR is internal rate of return, and MOIC is multiple on invested capital).